The team behind a travel planning app wrote a keyword matcher that sends any message containing "flight" to a fare lookup. It fires on "my flight was lovely" and misses "what does it cost to get to Lisbon?"

With tool use in the Claude API, that decision moves to Claude. Claude weighs the user's request against each tool's description and determines when a call is warranted, so the team describes the fare lookup in the `description` field of its tool definition and retires the matcher.

Once Claude chooses to call a tool, it returns a structured call, and who runs that call depends on the kind of tool. The travel app runs client tools itself, and its fare lookup is one of these. Anthropic runs server tools, such as `web_search`.